A night-shift supervisor runs his tablet in dark colors, while a day-shift colleague on a dark system prefers to force reports into light. Both need the same production page to be readable.

The Claude for Manufacturing plugin's house style, `shared/artifact-style.md`, requires both themes on every page and lists "Do not skip dark mode" among its prohibitions. Colors are design tokens, meaning CSS custom properties, and page builders must follow a three-part structure exactly:

1. A bare `:root` holds the light values.
2. A `prefers-color-scheme` media query is guarded by `:not([data-theme="light"])`.
3. `:root[data-theme="dark"]` repeats the values.

The reason for this arrangement is that an explicit toggle wins in either direction. The guard lets the colleague's light choice override her dark system preference, and the repeated values let an explicit dark choice take effect as well.